Email times and the daily session check both follow UTC on a default self-hosted Claude Managed Agents server, where risk detection runs each day at 6:00 AM. Nobody has to wait for that hour the first time, because enabling the feature, which an administrator does, starts the first check. Only a single check runs at any moment. A team that prefers its local zone for both the daily run and the times in emails supplies an IANA time zone, such as `America/Chicago`, in the setting `console.timezone`.